**Q: Updating a Claude workspace via the Admin API. I only want to change the fallback geography. Do I have to resend the allowed list so it isn't wiped?**

No resend is needed. In an Update Workspace request, a field that you leave out keeps its current value, so sending only `default_inference_geo` leaves `allowed_inference_geos` as it was.

Placement matters: both fields go inside the `data_residency` object of the request. That holds for Create Workspace as well as Update Workspace. `allowed_inference_geos` lists the geographies where the workspace may run model inference, and `default_inference_geo` is the one used when a Messages API request omits `inference_geo`. The new default has to be one of the allowed geos, so if it isn't on the list yet, update the list too.